**`cma-filesync`: role, footprint and build command**

`cma-filesync` runs as an extra container in every Kubernetes sandbox pod of self-hosted Claude Managed Agents and copies files in and out for the preview Files API. It raises each pod's limits by 0.5 CPU and 128 MiB of memory. With `$REGISTRY`, `$TAG` and `$PLATFORM` set, this command, run in the top directory of your release's archive, builds and pushes it:

```bash
docker buildx build --platform "$PLATFORM" -f kubernetes/filesync/Dockerfile -t "$REGISTRY/cma-filesync:$TAG" --push .
```